`window.devicePixelRatio` is the scaling factor that the Zoom plugin's immersive-mode example (in anthropics/knowledge-work-plugins, under partner-built/zoom-plugin) applies for Retina and HiDPI displays. Immersive mode is the Zoom Apps SDK Layers API view that takes over the meeting video area. The example stores the ratio in `dpr`, falling back to 1, and multiplies `x`, `y`, `width` and `height` by it before calling `zoomSdk.drawParticipant`. The `zIndex` value is passed as is.

```javascript
const dpr = window.devicePixelRatio || 1;

await zoomSdk.drawParticipant({
  participantUUID: uuid,
  x: 100 * dpr,
  y: 100 * dpr,
  width: 640 * dpr,
  height: 480 * dpr,
  zIndex: 1
});
```